**Swapping Opus 4.7 for Haiku 4.5 in my computer use request: just the model name?**

*I've got desktop control working on Claude Opus 4.7 with the November beta header and want to try Claude Haiku 4.5. I figure I change one string.*

The header changes as well. Claude Haiku 4.5 requires `computer-use-2025-01-24`, which goes with the `computer_20250124` tool version. The `computer-use-2025-11-24` header you send now belongs to the other beta models: Claude Opus 4.7, Opus 4.6, Opus 4.5 and Sonnet 4.6.

Computer use (screenshot, mouse and keyboard control) with Haiku 4.5 is in beta on every listed platform: the Claude API, both Google Cloud offerings, both Microsoft Foundry offerings, Amazon Bedrock, Amazon Bedrock (bedrock-runtime) and Claude Platform on AWS. Send the header on each request.